**Pre-launch checklist: shipping threshold compaction with Claude**

Run through these items before releasing a Messages API application that relies on threshold compaction, the beta feature that summarizes older context automatically when input tokens reach a threshold.

**1. The model is on the supported list.**
- Fable: `claude-fable-5-2`, `claude-fable-5-1`, `claude-fable-5`
- Mythos: `claude-mythos-5-2`, `claude-mythos-5-1`, `claude-mythos-5`, `claude-mythos-preview`
- Opus: `claude-opus-5-6`, `claude-opus-5-5`, `claude-opus-5`, `claude-opus-4-8`, `claude-opus-4-7`, `claude-opus-4-6`
- Sonnet: `claude-sonnet-5-6`, `claude-sonnet-5-5`, `claude-sonnet-5`, `claude-sonnet-4-6`
- Haiku: `claude-haiku-5-5`, `claude-haiku-4-5-20251001`

**2. The platform offers it.** Beta support exists on the Claude API, Amazon Bedrock, Amazon Bedrock (bedrock-runtime), Claude Platform on AWS, Claude Models on Google Cloud (Anthropic managed and Google managed), and Microsoft Foundry.

**3. The output limit leaves room for the summary.** The request's `max_tokens` caps the summary as well. The field is named `maxTokens` in Java and PHP and `MaxTokens` in C# and Go. A limit that is too low can leave the summary cut off or missing, and the API returns no error when that happens, so error monitoring will not reveal the problem.

**4. Claude Opus 5.6 requests meet the higher minimums.** That model writes long summaries. Give it a limit of at least 16,000. When it runs at the `xhigh` or `max` effort level, raise the limit to at least 64,000 and stream the response.